**Q: I added a skill on claude.ai, then ran a quick non-interactive Claude Code job on a brand-new machine, and the skill wasn't there. Did the sync break?**

Probably not. Claude Code downloads the skills from your claude.ai account in the background, and a short non-interactive run can end before a newly added skill has downloaded. In that case a later session downloads it. On a machine that hasn't synced your account's skills before, set this environment variable so that the run waits for the skill list before it answers the prompt:

```bash
export CLAUDE_CODE_SYNC_SKILLS=1
```

The variable doesn't help in sessions that never sync, such as one with only an API key, one in bare mode, or one started with `--safe-mode`. Terminal syncing also requires Claude Code v2.1.273 or later.